**Q: A tenant walks into our housing clinic holding a subpoena. Does the legal-clinic plugin point to anything for that? And is there a suggestion that applies to all clinics?**

Yes to both. Among its example cross-plugin checks, which are other plugins' skills wrapped in supervision, the `build-guide` skill in anthropics/claude-for-legal's legal-clinic plugin suggests `litigation-legal:subpoena-triage` for a housing clinic when the client brings in a subpoena. The student drafts the response plan, but the supervisor signs off. For any clinic, it suggests `privacy-legal:triage` when the student is handling a matter where personal data is shared outside the clinic. Claude offers these as examples while the supervising attorney builds the practice-area guide.